A real estate agent is tired of getting good advice that he must carry out alone. Claude tells him how to organize a buyer's shortlist, and he still has to dig through listing files, reread email threads, look up the client record and type up the result.

Claude Cowork, a mode of Claude inside the Claude desktop app, works in the user's own environment. It reads what is in the folder that the user points it at and writes finished outputs back. It pulls context from connected apps, such as email, calendar, messaging, drive and CRM. It also takes action with the user's tools instead of only describing what to do.

The agent points Cowork at his listings folder, connects his email and CRM, and asks for the shortlist. The finished document lands in the folder. By default, Claude asks before sending, deleting or sharing anything.